Skill and plugin scanning, offered on Claude Enterprise plans, returns one of three results for every item it checks: pass, warn, or fail. To reach a result, Claude reviews the contents of the third-party skill or plugin and looks for signs of malicious behavior. The review starts when the skill or plugin is uploaded or edited.